**`parallel()` call in the stakeholder example**

`parallel()` is a Python helper defined in the Claude Cookbook "Basic workflows" notebook (December 19, 2024; sample code, not production code). Its signature is:

```python
def parallel(prompt: str, inputs: list[str], n_workers: int = 3) -> list[str]:
```

The parallelization example passes it one shared prompt string first and the list of input strings, `stakeholders`, second. The function returns a list of result strings, which the example stores in `impact_results`:

```python
impact_results = parallel(
    """Analyze how market changes will impact this stakeholder group.
    Provide specific impacts and recommended actions.
    Format with clear sections and priorities.""",
    stakeholders,
)
```